The last background job of a supply chain forecasting agent has just returned, and its developer asks whether the agent can go back to small requests right away. It has been uploading the whole conversation since a demand model was still running at a summarization point.

Not yet. The agent left its Messages API message thread (beta header `message-threads-2026-08-12`), the short-lived server-side conversation, because an async tool call was running at a `compaction` block from the `compact_20260112` edit, which compacts at a token threshold. A finished job alone doesn't reopen threading. The agent waits for a later `compaction` block that passes both checks:

1. The block has a summary.
2. No call is running at it.

Until such a block arrives, requests go without `thread` and still send the edit. Once it does, start the next thread with `"thread": {"type": "create"}` from that block alone, leaving the earlier messages out.